Keeping a mobile team's permissions apart from a data team's on Claude Models on Google Cloud (Anthropic managed) takes more than two workspaces, since a granted IAM role reaches every workspace in its project. Give each team a separate Google Cloud project. An Anthropic organization is specific to one project, which is why setup has to be run again for each team's project. Step 1 is the Marketplace subscription, and the repeated run begins after it, at step 2, enabling the services.